Three people have dropped out of a study, and the sponsor's project lead asks whether to discard their results and recruit three more. For protocols drafted with Anthropic's clinical-trial-protocol skill, in the GitHub repository anthropics/healthcare, Section 7.2 answers both questions.

The results are kept. All data collected before withdrawal are included in analyses, and withdrawn participants stay in the intent-to-treat (ITT) population. As for recruiting more, withdrawn participants are not replaced unless the protocol specifies otherwise, so the project lead would need an explicit replacement provision to add three people on that basis.

Two site tasks accompany each withdrawal. The specific reason is recorded in the eCRF, the electronic case report form. Safety assessments are performed if possible, which the skill frames as encouraging the participant to complete a safety follow-up visit. The visit is encouraged, and the skill does not make it mandatory.